**Create workspace, add user. Python?**

*Need a "Production" workspace on Claude Platform with one existing org member in it, done through the API.*

Two Admin API calls cover it. The first creates the workspace and returns an object whose `id` you pass to the second, which adds the member:

```python
ws = client.beta.organization.workspaces.create(name="Production")
client.beta.organization.workspaces.members.add(
    ws.id, user_id="user_...", workspace_role="workspace_developer"
)
```

In `members.add`, the workspace ID is the positional argument, `user_id` names the person, and `workspace_role` sets their role within that workspace. Watch the naming: the argument is `workspace_role` with a value like `"workspace_developer"`, whereas changing a member's organization role with `users.update` uses `role` with a value like `"developer"`.